**Should a Linked billing refresh repeat the scopes and reuse my cached JWT?**

*With other OAuth providers I resend `scope` on refresh and load the client assertion once at startup.*

Drop both habits for Claude Platform Linked billing (an OAuth beta). Leave `scope` out of the refresh request, and read the client assertion from its file again on every refresh. The assertion is the JWT from your identity provider that authenticates your app. In Python, with `tokens` holding the customer's stored tokens and `CLIENT_ID` your app's client ID:

```python
def client_assertion() -> str:
    return Path(os.environ["CLIENT_ASSERTION_FILE"]).read_text().strip()

request = {
    "grant_type": "refresh_token",
    "refresh_token": tokens.refresh_token,
    "client_id": CLIENT_ID,
    "client_assertion_type": "urn:ietf:params:oauth:client-assertion-type:jwt-bearer",
    "client_assertion": client_assertion(),
}
```

Post that as JSON to `https://auth.claude.com/v1/oauth/token`, calling `client_assertion()` each time.